Compaction on the Claude API (beta) serves two purposes. First, by replacing older turns with a summary that Claude writes on the server, it lets a long conversation or agent task stay within the context window. Second, it holds the active context to a small size. The second purpose has value apart from the window limit, since response quality degrades as a conversation grows.